**Q: I thought an EFS bucket held nothing but encrypted blobs. A teammate says some of it is readable. Who's right?**

Your teammate. In the Terraform module for Enterprise Frontier Safeguards (EFS, in beta) on Claude models on Google Cloud (Google managed), a platform keeps this line:

```hcl
contents = "records_transcripts_cases"
```

With that setting, the Cloud Storage bucket in your project holds three kinds of content. Records are encrypted copies of prompts and responses. Alongside them are Safety Cases, plus readable text copies of the prompts and responses that were flagged. Leave the line in `main.tf`, because it is what lets you, as the platform serving Claude to end customers, review possible misuse.